**Q: Our developers on Sonnet 4.6 say their new Code sessions in Claude Desktop open in Auto mode now. Nobody touched the config. What happened?**

An app update changed the starting mode. From Claude Desktop v20.24353.0 (2027-01-05), new Code sessions on Claude Opus 4.6 and Claude Sonnet 4.6 also started in Auto mode, unless the managed setting `autoModeEnabled` is `false`. Because only an explicit `false` prevents it, a configuration that leaves the key unset gets the new behavior. To stop new Code sessions on those two models from starting in Auto mode, set `autoModeEnabled` to `false` in your managed configuration.